**How does the hillclimb report display each attachment type? I've got screenshots, HTML pages, PDFs and a few slide decks.**

The hillclimb report, `report.html` (state schema v2), chooses the display from the attachment's `kind` field:

| `kind` | Display |
|---|---|
| `image`, `svg` | Inline |
| `html` | Sandboxed, scrollable iframe |
| `pdf` | The browser's native viewer in a scrollable embed |
| `json`, `text`, `code` | A `<pre>` block |
| `file`, `url` | Download/open chip |

Your screenshots render inline, the HTML pages go in the iframe, and the PDFs open in the embedded viewer. Slide decks fall under `file`, which covers docx, pptx and anything else, so they appear as chips. Files referenced by path that are too large for the 2 MB inlining limit become download chips too. Every kind has a Hide/Show toggle.